Say an agent should keep subagents but have workflows switched off. In the Claude Managed Agents beta each of these is a small on/off object, written `{type: "enabled"}` or `{type: "disabled"}`, and the same shape applies to the third optional member, the advisor. They sit together in one top-level field of the CreateAgent body, `multiagent`, whose type is `multiagent_20261001`:

```json
"multiagent": {
  "type": "multiagent_20261001",
  "subagents": { "type": "enabled" },
  "workflows": { "type": "disabled" }
}
```

Agents that already exist may show the older type, `coordinator`, in that position.